**Approving every step of a long analysis**

Dr. Okafor, a genomics researcher, sits beside her laptop clicking approve each time Claude takes an action in the standalone Claude Science desktop app. She would rather be at the bench. Auto mode fits her situation: in auto mode, Claude approves its own actions instead of asking the member to approve each one. Whether members can use it depends on an organization setting.

If she asks her institute's administrator whether that setting was ever changed, the Claude Compliance API holds the record. The administrator calls `GET /v1/compliance/activities` and looks in the `updates` array of `ClaudeOrganizationSettingsUpdated` activities:

```json
{
  "type": "claude_science_auto_mode_enabled",
  "previous_value": false,
  "current_value": true
}
```

Type `claude_science_auto_mode_enabled` marks a change to the setting, and both value fields are optional booleans or null.